**Q: I've pasted the same axios call into a bunch of MCP tools and it's getting ugly. Is there a recommended way to share it?**

Extract it into a reusable function. The mcp-builder skill's Node/TypeScript guide in anthropics/skills, meant for projects already on v1 of `@modelcontextprotocol/sdk`, shows this generic helper:

```typescript
async function makeApiRequest<T>(
  endpoint: string,
  method: "GET" | "POST" | "PUT" | "DELETE" = "GET",
  data?: any,
  params?: any
): Promise<T> {
  try {
    const response = await axios({
      method,
      url: `${API_BASE_URL}/${endpoint}`,
      data,
      params,
      timeout: 30000,
      headers: {
        "Content-Type": "application/json",
        "Accept": "application/json"
      }
    });
    return response.data;
  } catch (error) {
    throw error;
  }
}
```

It accepts GET, POST, PUT or DELETE, with GET as the default. The helper sets `timeout: 30000`, sends `application/json` Content-Type and Accept headers, returns `response.data`, and rethrows errors to the caller.